ACME Travel is the travel demo in Anthropic's GitHub repository anthropics/commerce-agents, kept in the `examples/travel/` folder. The company is made up and its data is mock data. The demo runs two agents, a shopping agent and a merchant agent, over a single catalog. That catalog is date-bound and holds three kinds of product: stays, flights and experiences.